Reaching Customer 360 data and Salesforce capabilities from inside a Claude chat, with Salesforce's security, permissions and governance still respected, is the purpose that the Claude marketplace listing gives for the Salesforce MCP Server. The listing calls this access secure and says teams can work with it without leaving the conversation.